An astronomy club runs Claude Opus 5.5 against its image-stacking program and asks, "How does everything look?" The members wanted the frame count printed in tiny type along the bottom edge, but the agent never took a closer look.

In the `computer_toolset_20260801` computer use toolset, `zoom` is the action that shows a region at full resolution. Claude Opus 5.5 uses it when asked about small text or particular UI elements that can't be read at the screenshot's default resolution: status-bar text, sidebar file names, tab titles, line numbers, button labels. When it isn't zooming as expected, the question should point at a specific region or element and not the screen as a whole, for example, "What frame count does the status bar show?"

One rule matters for the executor afterward. Any coordinates sent after a `zoom` are still in the full screenshot's pixel space and are never relative to the zoomed image.